News & Events is one of the three categories in the overnight scan of the morning-note skill, which Anthropic publishes in anthropics/financial-services. It directs Claude to look for five kinds of item across the analyst's coverage: M&A (merger and acquisition) announcements or rumors, management changes, product launches or regulatory decisions, analyst upgrades or downgrades from competitors, and macro data or policy changes affecting the sector.